**Q: I manage a small team, and honestly we all agree we should modernize, but there's always some feature that's more urgent. Does Anthropic's playbook just tell us to stop shipping features for a while?**

No. Anthropic's Code Modernization Playbook recognizes the situation you describe: teams know modernization is the way forward, but all too often the short-term cost of delaying more pressing projects is too steep to pay, so the work gets put off. Its claim is that the trade-off can be avoided: "You don't have to choose between code modernization and shipping your next great feature." The approach it offers is agentic code modernization, which relies on agentic coding tools that embed coding models directly into development workflows.